**Passing values into an MCP prompt template**

Values that fill in a prompt template travel from client to server as a map of string keys to string values. Numbers, booleans and nested objects do not fit that type, because Model Context Protocol (MCP) version 2026-07-28 declares it as `{ [key: string]: string }`. The map may be left out of the request entirely. It is the `arguments` field of `GetPromptRequestParams`, sent with the `prompts/get` method by which a client gets a prompt.

```ts
arguments?: { [key: string]: string };
```